Claude for Legal gained a set of ready-to-use artifacts for legal work on October 28, 2026, when Anthropic introduced them. Artifacts are interactive tools used inside Claude. Legal professionals can adapt these ones with their own data and connectors and share them with colleagues across the business. In the announcement, Anthropic said that since it launched Claude for Legal in May, the requests it heard most often from legal teams were for simpler setup and for easier ways to work with colleagues.